**The "bound to a different conversation" error on Claude Opus 5.6**

"Bound to a different conversation" is a 400 error that the Messages API returns by default on Claude Opus 5.6. Whenever a request sends a thinking block (the model's reasoning from an earlier response) back, the API checks that the system prompt, tools, and messages before that block haven't changed. A request that fails the check gets this error. The same request might succeed on Claude Opus 5.5, so check whether your code edits earlier turns before you switch models.